**New to this. What shape does the `messages` list need when I count tokens with the Claude API, and how long can it get?**

For `POST /v1/messages/count_tokens`, `messages` is an array in which every item must be an object with two things: a `role` (who is speaking) and `content` (what was said). The simplest version is one `user` message:

```json
[{"role": "user", "content": "Hello, Claude"}]
```

A whole conversation works as well, with multiple `user` and `assistant` messages:

```json
[
  {"role": "user", "content": "Hello there."},
  {"role": "assistant", "content": "Hi, I'm Claude. How can I help you?"},
  {"role": "user", "content": "Can you explain LLMs in plain English?"}
]
```

On length, a single request is limited to 100,000 messages.